**Button heights and the 4px unit in Canopy**

A default button is 36px tall, a small one 32px and a large one 40px, and five styles are defined: primary, secondary, ghost, danger and disabled. Layout gaps build on a base unit of 4px, with 8px, 12px, 16px, 24px and 32px as the standard values. Corners are rounded 12px on modals, 8px on cards and dropdowns, and 4px at the small size. These measurements are part of the visual specification for Canopy, a JIRA-like app, in `prompts/canopy/BUILD_PLAN.md` in the archived repository anthropics/riv2025-long-horizon-coding-agent-demo.